**Q: I've practiced for twenty years and the `[verify]` tags clutter my drafts. They're just a style preference I can switch off in the litigation-legal customize skill, aren't they?**

No. The `/litigation-legal:customize` skill in Anthropic's claude-for-legal repository treats `[verify]` tags on cited authorities as a load-bearing guardrail and says "do not remove." The same applies to the FRE 408 / privilege gate on `/demand-draft`, the privilege header on matter outputs, and source attribution tags. The skill tells Claude to flag guardrail degradation, meaning a requested change that would weaken these protections. It also names two more items as load-bearing: the `[review]` flag and the "do not file without attorney review" framing.